A backend engineer named Tomasz keeps getting `404` when he asks the Claude API for his organization's list of permitted network ranges. He has checked the path, `/v1/organizations/ip_allowlist`, three times and it is spelled correctly, so he starts to suspect the endpoint doesn't exist.

The endpoint exists, but the IP Allowlist API is in beta and answers `404` in two cases. One is a request that lacks the header `anthropic-beta: admin-ip-allowlist-2026-10-22`, which every call to `GET /v1/organizations/ip_allowlist` must carry. The other is a request from an organization that is not enabled for this beta. Tomasz should add the header first:

```bash
curl https://api.anthropic.com/v1/organizations/ip_allowlist \
    -H 'anthropic-beta: admin-ip-allowlist-2026-10-22' \
    -H "Authorization: Bearer $ANTHROPIC_API_KEY"
```

If the header is present and the `404` persists, his organization may not be enabled for the beta.